**`RawMessageStartEvent` and `RawContentBlockStartEvent`**

`RawMessageStartEvent` and `RawContentBlockStartEvent` are the first two events printed when iterating over a basic stream in the Python SDK for Claude. `RawMessageStartEvent` comes first and `RawContentBlockStartEvent` second, matching the MessageStart and ContentBlockStart stages that open a streamed response. They appear in the output of code like this, where `client`, `model` and `messages` are already defined:

```python
stream = client.messages.create(
    model=model,
    max_tokens=1000,
    messages=messages,
    stream=True
)

for event in stream:
    print(event)
```